**Q: I keep hearing the name CoCounsel. What is it, and does Claude have anything to do with it?**

CoCounsel is Thomson Reuters' AI platform for legal and tax professionals. It helps them synthesize expert knowledge and deliver comprehensive advice to their clients. According to Anthropic's customer case study, Thomson Reuters uses Claude in Amazon Bedrock as part of its strategy to power CoCounsel, so Claude is involved. The case study lists Thomson Reuters as a large company in the legal industry, located in North America, with AWS as the partner and the Claude Platform as the product.